A developer building a math tutoring app for teenagers wants students to see how the tutor worked toward each solution. Her responses from Claude Opus 5.6 contain a thinking block, the part of the response that holds Claude's reasoning, but its text is an empty string.

The text is hidden by default. In the Claude Messages API, adding `display` with the value `"summarized"` to the `thinking` parameter puts a readable summary in every thinking block. In Python:

```python
thinking={"type": "adaptive", "display": "summarized"}
```

She can show that summary beside the answer, and she can read it herself to debug a prompt that gives odd results. What comes back is a summary, never the raw thinking. Turning it on doesn't change the bill, because the request costs the same whether the summary is there or not.